An event staffing company built an admin form where managers toggle what each agent may do. The developer copied the form's fields from an API response, made all of them mandatory, and now managers must enter the tool's name in two boxes.

The second box can go. In Claude Managed Agents (beta, header `managed-agents-2026-04-01`), each entry in the toolset's `configs` array is identified by `name`, and the server infers `type` from it. Requests may omit `type`, while responses always include it. Both entries below are acceptable:

```json
{ "name": "bash", "enabled": false }
```

```json
{ "name": "bash", "type": "bash", "enabled": false }
```

A request whose entries set only `name`, `enabled` and `permission_policy` is valid with or without `type`. The SDKs type these entries by tool (`Name` and `Type` in C# and Go), which doesn't alter the JSON that an entry serializes to.